`thinking: {"type": "between_tools"}` on a tool-free Claude API request leaves Claude Sonnet 5.5 answering directly, with no thinking beforehand. That lowers accuracy on tasks needing a few steps of working out, such as applying a rule. Adding this line to the system prompt changes nothing in that mode:

```text
Think the problem through before you answer.
```

Reasoning requests without tools belong on adaptive thinking, and that includes requests whose answer must be JSON.